A budget workbook changed overnight, and the controller asks Henrik in IT what Claude did to it during a colleague's late session.

Henrik's company sends Claude for M365 traces to a custom OpenTelemetry collector, which Claude Enterprise organizations and direct-provider deployments on Amazon Bedrock, Google Cloud Vertex AI, Microsoft Foundry, or an LLM gateway can configure. The record to read is the `agent.tool_execution` span, the primary record of what the model did to the document. It has SpanKind `INTERNAL`, and there is at most one per tool call.

He should look in two places in the turn's tree. The parent is the `agent.stream` span of the model call that requested the tool, or the turn's root span, `agent.query`, when the tool starts after that model call has ended. A PowerPoint slide worker's call is the exception: its parent is the `delegate_slides` span.